An account executive selling warehouse software writes his first message to a stranger and his final bid to a large company in much the same style, and wonders how they ought to differ. The Tone-by-Context Matrix in the Brand Voice plugin for Claude Cowork, built by Tribe AI, sets formality, energy and technical depth for each content type and gives each a key principle. Cold outreach is Medium formality, High energy and Low technical depth, under the principle "Hook fast, earn attention". An enterprise proposal is High formality, Medium energy and High technical depth, under the principle "ROI and precision". All three settings change between the two documents: the proposal is more formal, calmer and far more detailed than the opening message.